**`group.rbac_group_id` in the Claude API token usage report**

`group.rbac_group_id` is a response field of Get Token Usage By Dimension (`GET /v1/organizations/analytics/usage`), a beta Claude API endpoint that is unavailable to organizations with HIPAA readiness enabled. The field names the RBAC group, meaning the team, that a row's usage is attributed to, written as a tagged `rbac_group_...` ID. It has a value only when the request puts `rbac_group_id` in `group_by[]`. The activity resources spell the same team's ID identically, so the value can be sent back as an `rbac_group_ids[]` filter.

```bash
curl -G https://api.anthropic.com/v1/organizations/analytics/usage \
    -H 'anthropic-version: 2026-10-21' \
    -H 'anthropic-beta: analytics-usage-cost-2026-08-24' \
    -H "Authorization: Bearer $ANTHROPIC_API_KEY" \
    -d 'starting_at=2026-09-01T00:00:00Z' \
    -d 'group_by[]=rbac_group_id'
```